When a customer states a budget, a size or a dealbreaker, the shopping agent in Anthropic's commerce-agents repository is meant to prove it listened through the products it returns, not by repeating the details. The same holds for the recipient, dates and intended use. These six kinds of constraint are drawn from the message and from the profile supplied to the agent. The instruction, "let the results show that you did instead of reading them back," comes from the `search-discovery` skill.